The deal calculators in the BiggerPockets plugin for Claude give back a set of headline numbers for a real estate deal. The plugin's Claude marketplace listing names six: monthly cash flow, cap rate (capitalization rate), cash-on-cash ROI (return on investment), NOI (net operating income), maximum allowable offer, and total cash needed. Running the calculators requires BiggerPockets Pro or an active free Pro trial.